**Finding out which claims my identity provider sends to the Claude apps gateway**

*I'm new to OIDC. I think my `groups_claim` setting is wrong, but I can't tell what my identity provider is actually sending. Can the gateway show me?*

It can show you the claim names. Set `CLAUDE_GATEWAY_LOG_LEVEL=debug` on the Claude apps gateway. At that level, every sign-in and every refresh logs the names of the claims found in the id_token, the token your identity provider returns about the user. If `userinfo_fallback` supplied any claims from the userinfo endpoint, their names are logged too.

Compare those names with what you put in `email_claim` and `groups_claim`. Only names are written, never the values, so you can diagnose the two settings without personally identifiable information (PII) from the claims landing in the log.